Setting up sign-in for the console, the webpage of a self-hosted Claude Managed Agents server, is done once by an administrator. It has three parts: single sign-on together with the terminal login for developers, serving the console over HTTPS, and adding the console's address to the application in the identity provider. Before that, the console says that logging in isn't set up on this server. To verify the work, open the console and sign in.